The Claude in Chrome extension may fail to install or refuse to sign in. In that case the user should verify that they hold an active paid subscription (Pro, Max, Ultra, Team, or Enterprise), clear the browser's cache and cookies for claude.ai, and sign out of their Claude account and back in. Team and Enterprise members have one more check: asking their admin to confirm that the extension is enabled for the organization.